Two colleagues at a nonprofit each send Claude a direct message in Slack and compare results. Aisha linked her Claude account some time ago. Ben never did. They ask their administrator why their one-to-one chats are set up differently, given that both are in the same workspace.

Claude Tag treats one-to-one DMs according to whether the member has connected a Claude account. When the member has connected one, as Aisha has, the DM runs under that member's own claude.ai account. When the member hasn't connected one, as with Ben, the DM reaches bundles, the sets of access that an Owner or a Claude Tag admin applies in the admin settings.

An administrator checking what a member's one-to-one DM runs on should first find out whether that person has connected a Claude account.